The `group` object appears on every Rate Limits API entry in the Claude Admin API and identifies the rate limit group that the entry applies to. It always contains `type`, one of the values of the `group_type` query parameter, and `id`, an opaque identifier prefixed with `rlg_`. Entries of type `model_group` add `display_name`, a label such as `Claude Sonnet 4.x` that is for display only and might change.

```json
{
  "group": {
    "type": "model_group",
    "id": "rlg_01Kd5wMv8nSq2LcXy6tRfJ4b",
    "display_name": "Claude Opus 4.x"
  }
}
```